`hooks/stop-hook.sh` is the hook script of the ralph-loop Claude Code plugin, and its job is to prevent the session from exiting so that the loop keeps going. Before doing anything else it checks for the state file. If `.claude/ralph-loop.local.md` does not exist, no loop is active, so the script exits 0 at once and the session is allowed to stop.

```bash
RALPH_STATE_FILE=".claude/ralph-loop.local.md"

# Quick exit if no active loop
if [[ ! -f "$RALPH_STATE_FILE" ]]; then
  exit 0
fi
```